**Estimating thinking tokens during a stream in Python**

An application that streams a response with the Anthropic Python SDK can receive an estimate of tokens inside the deltas of a thinking block, rather than an exact count. This capability was introduced as a beta on 2026-05-21, when version 0.104.0 added support for it under the name thinking-token-count.